Lena, an HR manager, has to rewrite the onboarding handbook over several rounds. Reference policies sit in cloud storage, and she is unsure where the handbook itself should live while Claude drafts and redrafts it.

In Claude Cowork, the answer is the working folder, a folder on her computer that she adds from the message box in the Claude desktop app. That is where Claude edits files directly, so it is the place where documents get built and revised.

Cloud-based files, which Claude reaches through connectors (links to apps such as cloud storage), behave differently. What Claude may do with them varies by connector, and some connectors only read and search. Lena keeps the handbook in her working folder for the revisions and uses a connector to pull in the policies stored in the cloud.